No beta opt-in is needed to retrieve a Plugin version with `GET /v1/organizations/plugins/{plugin_id}/versions/{version}` on the Claude API, provided that the request carries `anthropic-version`, for example `anthropic-version: 2026-10-21`. That version header is mandatory whenever the beta header is absent. A Claude Enterprise organization may still include the beta header, since the Plugins API's Get Plugin Version endpoint accepts it. Its exact form is `anthropic-beta: ce-plugins-2026-09-01`.